Midway through a trial of a new reporting tool, a nonprofit's communications officer has questions that have nothing to do with her campaigns. What does the tool cost, which plan suits her, and why will one account not connect?

Since the tool is Adspirer Marketing Analytics, a plugin for Claude, she can ask those questions in Claude. The plugin includes a skill called `adspirer-analytics-product-help`, which answers questions about Adspirer Marketing Analytics itself rather than about ad performance. Adspirer's listing names the topics it covers: supported platforms, pricing, plans, usage quota, connections and troubleshooting. The listing also says where the answers come from: current documentation. Her cost and plan questions fall under pricing and plans, and her stuck account falls under connections and troubleshooting.